**Q: I heard Claude has a safer box for typing in PINs and API keys while it browses. That's only in Claude in Chrome, right?**

Claude in Chrome is one of three browsers that support it. The secure form for PINs and API keys, which Anthropic announced in the Claude changelog on Dec 18, 2026, works with the built-in browser in Claude Cowork, with Claude in Chrome, and with the cloud browser. In any of the three, you can type the PIN or API key into the form rather than pasting it into your chat. Your plan affects which browsers you have, though: Team and Enterprise plans don't include the cloud browser.